**Troubleshooting: approval prompts for built-in web search in Claude Desktop on third-party (3P)**

Built-in web search is the `managedMcpServers` entry with `"server": "websearch"`, written into the configuration or added under **Connectors** as a **Web search** server in the in-app configuration window. In the Claude tab, Claude normally runs each search without an approval prompt, and no `toolPolicy` is needed for that.

**Symptom: users are asked to approve searches.** Check these causes.

- *An explicit ask policy.* If `web_search` is `"ask"` in the entry's `toolPolicy`, or `WebSearch` is `"ask"` in `builtinToolPolicy`, Claude Desktop asks before every search, including in Auto mode.
- *Standing approvals are off.* With `mcpPersistentAlwaysAllowEnabled` set to `false`, the app asks outside Auto mode. The user can then allow searches for the rest of the task.
- *The user chose to be asked.* Look under **Plugins > Your plugins > Show all**, open the server's page and check whether the **Permissions** tab shows **Needs approval**. This also applies only outside Auto mode.
- *An older app.* Versions before Claude Desktop 19.9903.0 prompt for each search unless the policy is `"allow"`.

The last three causes don't apply when the entry's `toolPolicy` sets `web_search` to `"allow"`, as in this Tavily entry (the helper path is for macOS and Linux, and `brave` or `exa` are the other hosted vendors):

```json
{
  "name": "Web search",
  "server": "websearch",
  "provider": "tavily",
  "headersHelper": "/opt/org/bin/tavily-headers",
  "toolPolicy": { "web_search": "allow" }
}
```

**Symptom: searches run with no prompt, but users must read each query before it leaves the device.** Set one of the two `"ask"` policies from the first item.